Two brothers who own a bicycle repair shop are meeting on Friday to decide whether they can afford another mechanic. Tomasz, the older one, wants to know what the shop earned, what it owns and owes, how money moved, and which customers are late paying.

Each question corresponds to a report that the Intuit QuickBooks plugin for Claude can run, going by its marketplace listing. The listing names "P&L, balance sheet, cash flow and A/R and A/P aging" as examples. P&L means profit and loss. A/R is accounts receivable, the money customers owe the shop, and A/P is accounts payable, the money the shop owes others; aging reports sort those amounts by how long they have been outstanding. Since the plugin works with QuickBooks Online, Tomasz could request these reports in Claude before the meeting.